No synchronization layer means no such layer to introduce errors or delays, and that is the benefit Anthropic's case study gives for working natively in a home care agency's electronic medical record. Existing workflows and audit systems see each action immediately, whether it is a shift note written, a schedule updated, or visit documentation posted. Caregiver profiles are read from the same record. This is how Zingage, an AI agent platform built on Claude, operates.